**The directory tool grows a usage tab**

An advertising agency's internal directory already lists the members of its Claude Enterprise organization. The developer adds a usage tab, and those calls return `403 Forbidden`.

The tool's Enterprise Admin API key reaches only what its scopes allow. It holds `read:members`, and the error message names the scopes that the endpoint accepts, here `read:analytics`. A scope can't be added to a key after it is created in claude.ai, so the fix is a replacement. First get access to the Claude Enterprise Analytics API, which `read:analytics` requires. A primary owner then creates a key with both scopes at https://claude.ai/admin-settings/api-access; an organization owner can select only Compliance API scopes. Store the secret, which starts with `sk-ant-api01-` and is shown in full only once. Switch the tool, check that its calls succeed, and delete the old key on that page.